Some requested services have no matching coverage policy, which may be a sign that the service is not typically covered. Anthropic's prior-auth skill for Claude Code, in anthropics/healthcare, has Claude warn the reviewer of that possibility and leave the next move to them. The reviewer can either stop the review or let it proceed as a general medical necessity review. This handling is the "If no policy found" case in Step 2 of the Intake & Assessment subskill.